A third-grade teacher shows a picture of equal groups and asks, "Which expression matches the picture?" Half the class writes the factors in one order and half in the other, and both halves can defend their pick.

Anthropic's k12-check-for-understanding skill uses this wording as its example of an ambiguous stem, the question part of a multiple-choice item. The question leaves the reversed factor order open, since `a × b` and `b × a` are the same number and nothing says which factor counts the groups.

The skill's repair is to name the property in the stem: "Which expression shows the number of groups times the size of each group?" That version rules out the reversed order, so the reversed expression can stay as a wrong choice. Naming the property is the first repair the skill lists for items with two defensible answers, ahead of removing a choice.